`Messages` has three entries on a request that edits an Agent Skill's earlier output in the Anthropic Go SDK: the first user message, Claude's reply converted by `response.ToParam()`, and the new instruction. `Tools` declares the same code execution tool as the first request. `Container` also repeats the skills and adds the container id if the response had one.

```go
Tools: []anthropic.ToolUnionParam{
    {OfCodeExecutionTool20260521: &anthropic.CodeExecutionTool20260521Param{}},
},
Messages: []anthropic.MessageParam{
    anthropic.NewUserMessage(anthropic.NewTextBlock("Create a 3-slide presentation on X")),
    response.ToParam(),
    anthropic.NewUserMessage(anthropic.NewTextBlock("Add a fourth slide")),
},
```